**`prefix_mismatch_behavior` in an error handler**

`thinking.block_binding.prefix_mismatch_behavior` tells the Claude API what to do with a thinking block whose preceding content has changed. A recovery handler starts every request with the beta header `anthropic-beta: thinking-binding-controls-2026-08-01` and this setting:

```json
{
  "thinking": {
    "type": "adaptive",
    "block_binding": {
      "prefix_mismatch_behavior": "error"
    }
  }
}
```

A failure then arrives as a 400 error on every model. When "The block is bound to a different conversation" appears, the handler logs it, changes that one conversation to `"drop_block"` for all of its later requests, saves the choice alongside the conversation, and resends a single time.